October 15, 2026 is the earliest date on which the Haiku model released on October 15, 2025 can be retired. That model, Claude Haiku 4.5, remains available under the status "Active (legacy)". A team planning how long to keep an integration on it should weigh a move to its successor, because the current model in the Haiku line is Claude Haiku 5.5 and migration to it is worth considering.